**Two controls for one response: `thinking` and `effort` in the Claude API**

The Claude API separates the question of whether Claude reasons before answering from the question of how hard it works overall. The `thinking` parameter answers the first question: it decides whether Claude produces thinking blocks, the reasoning that comes ahead of the answer. The `effort` parameter answers the second: it sets how much work goes into the whole response. Effort is usable whether thinking is active or not.

The two controls overlap in adaptive thinking, the mode in which Claude determines when and how much to think. In that mode, the effort level also governs how frequently thinking happens and how deep it goes. Raising effort makes Claude quicker to start thinking and inclined to think for longer. Lowering it allows Claude to answer simpler problems with no thinking at all.

Because of this overlap, developers sometimes confuse the values that belong to each parameter. The word `adaptive` names a thinking mode. It is not an effort level and must not be passed as an `effort` value. Effort takes levels such as `low`, `medium` and `high`.

One situation does not follow the pattern of more effort bringing more thinking. In a tool-use loop, the application runs the tools that Claude calls and sends the results back in follow-up requests. A follow-up request that only processes tool results can skip thinking at any effort level, so a turn without a thinking block can occur even when effort is high.